Two tickets are open on the board of a legal-themed mystery game studio. One says "plot generator uses Claude Opus 4.5, needs a new model." The other says "dialogue engine lost its quick responses on Claude Opus 4.8." The lead developer wonders whether one evaluation round can settle both.

It can, since Claude Opus 5.5 was the named target in each case. On November 23, 2026, Anthropic deprecated Claude Opus 4.5, scheduled its Claude API retirement for January 22, 2027, and recommended migrating to Claude Opus 5.5. Dates on other platforms are under Model deprecations.

On November 30, 2026, fast mode (`speed: "fast"`) was removed for Claude Opus 4.8. To continue using it, the dialogue engine migrates to Claude Opus 5.5 and keeps `speed: "fast"`. Staying on Claude Opus 4.8 is also possible, with `speed` removed.